**Q: Our researchers use Claude Science all day, yet the `science` line in our cost breakdown looks tiny. Where could the rest be?**

It may be under the chat and Cowork products. When you call the beta Get Cost By Dimension endpoint (`GET /v1/organizations/analytics/cost`) with `group_by[]=product`, the value `science` stands for Claude Science. Use of the Claude Science plugin in chat and Cowork, however, can be reported under `chat`, `cowork` or `chat_cowork_unified` instead. The last of these is Chat and Cowork unified, which is Cowork's features inside claude.ai chat.

If your researchers mostly work through the plugin, check those three rows as well, since the `science` row won't necessarily include that usage.